# Administrator's note: dates and emails on the Claude Team plan for scientists

A lab on the Claude Team plan for scientists, the discounted Claude Team plan for verified research groups, has four points in time to track. Anthropic sends a message for each one.

| Point in time | What happens | Message |
|---|---|---|
| Seven business days | Most applications are reviewed within this time | Email on approval |
| 12 months from sign-up | Discounted pricing ends and seats renew | Workspace admins are notified beforehand |
| 90 days without activity | The group may go back to standard Team pricing | Workspace admin is emailed beforehand |
| August 27, 2026 | Earlier discounted workspaces move to the new pricing | Workspace admin gets an email with details |

**Application.** The principal investigator (PI) or lab lead applies at claude.com/programs/team-plan-for-scientists and confirms their institutional affiliation to verify eligibility. After the approval email, workspace setup and invitations can begin right away.

**Renewal.** Seats renew at whatever price the plan carries at that time, which is called the then-current price.

**Inactivity.** The return to standard pricing is something Anthropic may do, and its purpose is to direct discounted seats to active researchers.

**Pricing move.** This row applies only to workspaces that were on the discounted Team plan before August 27, 2026. Their billing charges after that date use the new pricing without any action from the lab, and so do seats added after that date. A standard Team plan getting the discount for the first time is not moved automatically.